**Q: Go SDK for Anthropic: how do I list my org's workspaces?**

Call `client.Organization.Workspaces.List`. In the Anthropic Go SDK (anthropic-sdk-go), this method sends GET /v1/organizations/workspaces and lists the organization's workspaces. It needs only a `context.Context` and a query value of type `anthropic.OrganizationWorkspaceListParams`, with no ID argument. The return value is `(*pagination.Page[anthropic.Workspace], error)`, so you receive a page of `anthropic.Workspace` items rather than a plain slice. If you already know a workspace's ID and want only that one, use `client.Organization.Workspaces.Get(ctx, workspaceID)` instead.

```go
page, err := client.Organization.Workspaces.List(
	ctx,
	anthropic.OrganizationWorkspaceListParams{},
)
if err != nil {
	return err
}
// page is *pagination.Page[anthropic.Workspace]
```